**A first Python message to Claude Opus 5.6 through your Google Cloud project**

Sending one test message takes a client, a model ID, a token limit and a user turn. Holders of a zero data retention (ZDR) arrangement should first confirm that it covers Claude Opus 5.6.

```python
from anthropic import AnthropicGoogleCloud

client = AnthropicGoogleCloud()
message = client.messages.create(
    model="claude-opus-5-6",
    max_tokens=1024,
    messages=[{"role": "user", "content": "Name three primary colors."}],
)
print(message)
```

The class instantiated on the second line, `AnthropicGoogleCloud`, is the beta Python SDK client for Claude Models on Google Cloud (Anthropic managed).